"Run" and "See" mark two different ways for Claude to use a script bundled in an Agent Skill, and the instructions should make clear which one applies.

- "Run `analyze_form.py` to extract fields" asks for execution, the most common case.
- "See `analyze_form.py` for the field extraction algorithm" asks Claude to read the file as reference, which suits complex logic.

Execution is more reliable and efficient, so it is preferred for most utility scripts, the pre-made scripts a Skill provides.